**I'm new to the SDK and noticed `sdk_mcp_manifests_parked` in the initialization types. Am I supposed to handle those values?**

No, your application can leave it alone. In the TypeScript Agent SDK, `sdk_mcp_manifests_parked` on `SDKControlInitializeResponse` and its counterpart on the `initialize` request, `sdkMcpServerManifests`, exist for SDK MCP servers, the in-process servers you create with `createSdkMcpServer()`. Application code neither sets nor reads either field.

For reference, the response field is an optional record keyed by string, and each value is one of `"parked"`, `"already_connected"`, `"protocol_version_mismatch"`, `"malformed"` or `"not_honoured"`.